**Recipe: carrying a late-added MCP server into the next turn (Python SDK, Claude Messages API, beta)**

This recipe picks up after a first request to `claude-opus-5-6` has added an MCP connector server named `calendar`. The history at that point holds a user turn followed by this system message:

```json
{"role": "system", "content": [{"type": "tool_addition", "tool": {"type": "tool_definition", "definition": {"type": "mcp_toolset", "mcp_server_name": "calendar"}}}]}
```

The `tool_definition` wrapper holds an ordinary `mcp_toolset`, identical to what `tools` would accept, `default_config` and `configs` included. The block carries only the server's name. Its `type`, `url`, `name` and `authorization_token` belong in the request's `mcp_servers` list and never in a `tool_addition` block.

**Step 1. Read the reply by block type.** An `mcp_tool_listing` block leads the response for each server whose tools the API fetched, which makes `content[0]` the wrong place to look for text.

```python
for block in response.content:
    match block.type:
        case "mcp_tool_listing":
            print(block.mcp_server_name, [tool.name for tool in block.tools])
        case "text":
            print(block.text)
```

**Step 2. Store the assistant message as received, then add the next question.**

```python
messages.append({"role": "assistant", "content": response.content})
messages.append({"role": "user", "content": "And the day after?"})
```

**Step 3. Repeat both beta headers on the new request.**

```python
response = client.beta.messages.create(
    model="claude-opus-5-6",
    max_tokens=1024,
    betas=["inline-tools-2026-09-15", "mcp-client-2026-09-15"],
    mcp_servers=mcp_servers,
    tools=tools,
    messages=messages,
)
```

Here `mcp_servers` and `tools` are the lists from the first request. Given an unmodified assistant message and both headers, the API relies on the saved listing and skips a fresh fetch from the server. To dictate the list yourself, pin the MCP server's tool list. Every request that uses the MCP connector remains under the connector's data retention terms.